A property management firm is planning an agent that works through maintenance requests over long sessions. The developer's draft budget has a single column for tokens, copied from an earlier chatbot project.

Claude Managed Agents is billed on two dimensions, so the budget needs a second column. The first dimension is tokens, charged at the standard rates of the model in use. The second is session runtime, listed at $0.08 USD per session-hour, which accrues only while a session's status is `running`. On Amazon Bedrock these rates don't apply, because AWS bills the usage there.

The firm is also weighing self-hosted Claude Managed Agents. To get a price for that option, the developer should contact the firm's Anthropic account team.